"Always on" is the API support listed for classifier refusals in both the Messages API and Managed Agents on Claude Platform. Classifier refusals are responses that a safety check ends with no answer or only part of one. The label comes with two qualifiers: refusals apply to select models, and their status is either available or beta depending on the API. On the Claude API, for example, the Messages API is Available and Managed Agents is Beta.